Customer conversations and company records were the reason Shahboz Ibragimov wanted his agents' access kept under control. The Anthropic Japan business development representative runs a group of agents, called the Nakama, that can reach his email and Anthropic's Salesforce records. As he explained on October 16, 2026, his answer was to keep the credentials for those services in managed vaults, a feature of Claude Managed Agents (beta), Anthropic's managed agent infrastructure on the Claude Platform.